Sam, a platform engineer, has been sending hand-built HTTP requests to `/v1/environments` from a TypeScript service and casting each response to `any`. A reviewer asks for typed calls instead.

The Anthropic TypeScript SDK wraps these endpoints in its beta namespace as `client.beta.environments`:

```ts
client.beta.environments.create({ ...params });
// POST /v1/environments
client.beta.environments.retrieve(environmentID, { ...params });
// GET /v1/environments/{environment_id}
client.beta.environments.update(environmentID, { ...params });
// POST /v1/environments/{environment_id}
client.beta.environments.list({ ...params });
// GET /v1/environments
```

`create`, `retrieve` and `update` each return a `BetaEnvironment`, and `list` returns `BetaEnvironmentsPageCursor`. Sam replaces the casts with those two types. For `retrieve` and `update`, the environment ID comes first and the request parameters second, and an update travels as a POST to the environment's path.